Surveyors upload large drone photos to a roofing company's estimate-writing agent. The developer worries that the images will bloat the database and starts pricing a much bigger database instance.

The photos themselves won't live there. When you turn on the Files API in self-hosted Claude Managed Agents, the server keeps each file's contents in your file store, which is either a bucket or a directory. The database holds the file's name, size, and owner.

Capacity planning for the photos therefore belongs to the bucket or directory that the developer picks as the file store. The split also shapes backups: a database dump captures what each file is called, how big it is, and who owns it, but not the image data, so a complete copy of the uploads needs the file store as well.